A file can remain on a user's machine while only its token is sent: this option is claimed in the Claude marketplace listing for the Emem plugin, which provides memory for AI agents. The wording is that files "can stay" local, so it describes something available to the user. The same listing states that notes, files and observations kept in Emem are private to the account.